**Q: I'm writing a helper that predicts whether a Claude model switch keeps earlier reasoning. Does it need the cloud platform as an input, and how should it treat mixed histories?**

Model compatibility needs no platform input. Which Claude model reads another's thinking blocks (reasoning sent back from earlier turns) is the same on every platform.

For a mixed history, check each model that wrote blocks against the destination, one at a time, rather than only the most recent model. Take a history with blocks from Claude Haiku 5.5 and Claude Fable 5.1 that moves to Claude Opus 5.6. Opus 5.6 reads the Haiku 5.5 blocks and can't read the Fable 5.1 blocks.

Moving between accounts is a separate matter, because some models' blocks work only in the account that produced them or a linked one.